A Model Context Protocol (MCP) feature can still be present in the specification long after its earliest removal, meaning the first revision released as Current on or after its minimum deprecation window elapses. The end of the window does not delete anything by itself, because removal is a step that Core Maintainers may take during release preparation. Until they take it, the feature stays in the state MCP calls Deprecated, and there is no limit on how long it may stay there.